**Two ways code gets run while Claude tends a pull request**

No prompt appears before your Claude Code hooks run during a `/ship` or `/steward` watch, Claude's continuing work on your pull request, and the file that a hook runs may be one that Claude changed. The second route comes from other people. Merge access to the repository is enough to write instructions that Claude will follow whenever your checkout contains them. Code from either route can run on your machine with your credentials. The instructions live in this file:

```text
.claude/skills/steward/SKILL.md
```